Three identifiers and one file path tell the `ant` CLI how to use Workload Identity Federation when `ant apply` updates Claude API resources from GitHub Actions. First create a federation rule and a service account. The rule's `fdrl_...` ID goes into `ANTHROPIC_FEDERATION_RULE_ID`, and the account's `svac_...` ID into `ANTHROPIC_SERVICE_ACCOUNT_ID`. Your organization's UUID belongs in `ANTHROPIC_ORGANIZATION_ID`. The location of the identity token is set with `ANTHROPIC_IDENTITY_TOKEN_FILE`. All four sit under the job's `env` key:

```yaml
env:
  ANTHROPIC_IDENTITY_TOKEN_FILE: /tmp/gha-jwt
  ANTHROPIC_SERVICE_ACCOUNT_ID: svac_...
  ANTHROPIC_FEDERATION_RULE_ID: fdrl_...
  ANTHROPIC_ORGANIZATION_ID: 00000000-0000-0000-0000-000000000000
```